**Where can I see our Priority Tier traffic in Anthropic's reporting APIs, and which ones put a price on it?**

Requests made under a Priority Tier commitment are visible on `/v1/organizations/analytics/usage` in the beta Usage and Cost Analytics API, labeled `service_tier: "priority"`. Group by `service_tier` to separate them from other traffic.

The cost side doesn't price them. On `/v1/organizations/analytics/cost`, those requests contribute zero token cost, and the commitment fee isn't included in the data either.

Falling back to the legacy `GET /v1/organizations/cost_report` doesn't fill the gap, because it leaves out Priority Tier costs as well, unlike the legacy `GET /v1/organizations/usage_report/messages`. A total from either cost endpoint therefore understates what a Priority Tier customer pays.